**Q: I've got a packed afternoon. What do I give up if I take the two-minute setup of the product-legal plugin over the longer one?**

A: In the cold-start interview for the product-legal plugin from Anthropic's claude-for-legal repository, the 2-minute quick setup captures three things: your role, your review framework level (formal gate vs. advisory), and your product/practice context (consumer, enterprise or both). Everything else gets sensible defaults.

The 15-minute full setup adds five items: your risk calibration table, which records what blocks and what ships at your company, your escalation matrix, your review framework categories, your house memo format, and your launch tracker integration. Choosing quick isn't final, since you can upgrade to the full interview at any time.